`WriteableBitmap` is the WPF image class that the Zoom plugin's Video SDK Windows guide (Anthropic's knowledge-work-plugins repository) offers as a higher-performance alternative to converting frames through a PNG stream. The pattern creates the bitmap and locks it:

```csharp
var writeableBitmap = new WriteableBitmap(width, height, 96, 96, PixelFormats.Bgr24, null);
writeableBitmap.Lock();
```

Pixels are then written inside an `unsafe` block using `BackBuffer` and `BackBufferStride`. Three calls finish the job:

```csharp
writeableBitmap.AddDirtyRect(new Int32Rect(0, 0, width, height));
writeableBitmap.Unlock();
writeableBitmap.Freeze();  // Thread-safe
```